**Retrieve a Message Batch on Google Cloud (Anthropic managed)**

On Google Cloud (Anthropic managed), the Retrieve a Message Batch call goes to `claude.googleapis.com`. Its URL names the project, the `global` location and the workspace, followed by `/invoke/v1/messages/batches/` and the batch ID. The Bearer token is an access token printed by gcloud.

```bash
curl https://claude.googleapis.com/v1/projects/$ANTHROPIC_GOOGLE_CLOUD_PROJECT/locations/global/workspaces/$ANTHROPIC_GOOGLE_CLOUD_WORKSPACE_ID/invoke/v1/messages/batches/$MESSAGE_BATCH_ID \
    -H 'anthropic-version: 2026-10-21' \
    -H "Authorization: Bearer $(gcloud auth application-default print-access-token)"
```